Some of Rachel's clients own private funds that are tracked outside her main portfolio system. She wants her meeting prep to notice them without reading the same positions twice.

The lightweight held-away alts check in the pre-meeting skill of Anthropic's Claude for Financial Advisors plugin does this. Each connected alternative-investments platform (for example CAIS, iCapital or Addepar) whose holdings the prep doc doesn't already read gets one extra `source-extract` subagent read. A platform already read is skipped, since its holdings report its alts through lookthrough.

The skill tells Claude to search for each platform by its own name before deciding that none is connected, because a search for the CRM, portfolio system or custodian doesn't cover them. Where the need depends on which system the advisor names as book of record, the read waits and goes out only if the answer leaves the platform's holdings unread.